**Why no open count appears when the register is unreachable**

An open count requires reading every row of a site's Quality Register, and a page that could not read them has no count to print. In that situation the reply carries a Quality page inside the conversation that covers the current nonconformance report alone and says so, together with "The Quality Register was not updated: [reason]." The summary table keeps the report's row, labelled as not stored. This is the fallback that the Claude for Manufacturing plugin's `ncr-writeup` skill prescribes for a failed register update.